**Working with a single service account member of a workspace in the Claude API**

To retrieve, update or delete one service account workspace member through the Claude API's beta organization endpoints, a caller authenticates with an `org:admin`-scoped OAuth access token, since these calls do not take Admin API keys. The address combines two IDs:

```
/v1/organizations/workspaces/{workspace_id}/service_accounts/{service_account_id}
```

Deleting uses `DELETE` (Delete Service Account Workspace Member), updating uses `POST` (Update Service Account Workspace Member), and retrieving uses `GET` (Get Service Account Workspace Member).